When click-through has been falling, a marketer needs to know what is behind the decline. One way to investigate is to set campaigns side by side across time and look at their subject lines, the dates they were sent and what they contained. Claude users get this comparison, along with an explanation of the pattern, through the plugin for Campaign Monitor, a platform for creating, sending and measuring marketing campaigns.